**Whose machine does `pip install` touch?**

If Claude asks through the Claude API to run `pip install requests`, the package lands wherever the developer's application chooses to run that command. Claude only produces the request; nothing is executed until the application passes the command to a bash session it owns, in the developer's environment. This arrangement is what the term client tool describes, and the bash tool (current version `bash_20250124`) is one. The application reports the outcome back to Claude as a `tool_result`.